Sorting through a log file full of mixed identifiers and saved JSON, a site reliability engineer wants to pick out the entries that describe groups in his company's Anthropic organization.

The example response of the Claude API's Get RBAC Group endpoint, which retrieves one RBAC Group by ID, gives him two markers. The group's `id` begins with the prefix `rbac_group_`, and its `type` field holds the string `"rbac_group"`:

```json
{
  "id": "rbac_group_012rppKaSVsmTo6NqRDXQXNF",
  "type": "rbac_group"
}
```

This excerpt shows only those two fields of the larger example. Searching the log for `rbac_group_` turns up candidate IDs, and he can pass one as `rbac_group_id` in `GET /v1/organizations/rbac_groups/{rbac_group_id}` to fetch the record. That lookup is possible only for Claude Enterprise organizations, the sole audience of the RBAC Groups API.